Owner access, the Claude Enterprise beta setting that gives a custom role an Owner's admin permissions, applies only to members whose role is set to Custom. This condition matters when moving an existing Owner onto such a role. Anthropic advises a specific order: add the Owner to the group first, and change that person's role afterward.